An AWS workload built on Claude Haiku 5.5 that must raise or lower effort between turns has one listed option, and the same holds for Claude Sonnet 5.5 and Claude Opus 5. The two Bedrock lists, Amazon Bedrock and Amazon Bedrock (`bedrock-runtime`), leave all three out. The option that includes them is Claude Platform on AWS, whose per-message effort beta for the Messages API also extends to Claude Fable 5.2, Claude Fable 5.1, Claude Opus 5.6, Claude Opus 5.5 and Claude Sonnet 5.6.